Registering your OIDC provider with Anthropic and stopping there leaves workloads unable to call the Claude API with their identity tokens. That registration only settles who signs the JWTs. Anthropic also needs a description of acceptable claims and an identity for the minted token to act as. In Workload Identity Federation, these pieces are the federation issuer (`fdis_...`), the federation rule (`fdrl_...`), and the service account (`svac_...`), and you configure all three in the Claude Console first.